**Evidence to share when your authorization server won't accept Claude's grant**

Your authorization server refuses Claude's identity token as a JWT bearer assertion, Claude reports `injection failed` with HTTP 502, and no troubleshooting entry for Claude Tag federated agent access fixes it. The Anthropic account team then needs both sides of the exchange from you, namely the request and the response that your server logged. Remove any token first, whether it is the `assertion` in the request or an `access_token` in a response, because tokens must never be sent.